At nine each morning, dozens of developers at Noor's software company open Claude Code cloud sessions together, and new machines come up slowly. She suspects that only a few launch scripts can run at the same time.

She can check this on the orchestrator of her Claude Code self-hosted environment, a public beta on Team and Enterprise plans. The orchestrator starts runners as sessions queue, running its `spawn-runner` hook in a set number of slots. On Claude Code v2.1.348 or later, two Prometheus series show them:

- `claude_code_self_hosted_orchestrator_spawn_hook_slots` is the total number of slots.
- `claude_code_self_hosted_orchestrator_spawn_hook_slots_busy` is the number in use.

When every slot is busy, the orchestrator waits for a free slot before it polls for sessions. If the two values are equal during the morning rush, the setting to look at is the `--hook-concurrency` flag, which sets the total.